`external_user_details` is an optional object that describes the end customer in a Claude API `POST /v1/user_profiles` request, which creates a user profile for attributing that customer's requests. Its fields include `entity_type`, `country`, `reference_id`, `onboarded_at`, `account_status` and `email_hash`. The `metadata` object is separate and sits at the top level beside it, not inside it.

```json
{
  "external_user_details": {
    "entity_type": "individual",
    "country": "ES",
    "reference_id": "user-4821",
    "onboarded_at": "2026-03-15T10:00:00Z",
    "account_status": "active",
    "email_hash": "8fac453d04351152e705c17d1ce2a0f079400e2a0edf662e97d803427fd608c9"
  },
  "metadata": {
    "plan": "pro"
  }
}
```